In the adoption dashboard of a freight-booking startup, clicking an employee's name shows a timeline of Claude Code telemetry, streamed through OpenTelemetry (OTEL) to the startup's own servers. The developer wants the same click to list that person's session transcripts, fetched from Anthropic through the Compliance API on Claude Enterprise. The first draft guesses at matches by lining up timestamps.

The guessing is unnecessary. OTEL events from Cowork or Claude Code share organization and user identifiers with Compliance API records, so the two can be joined on those values. The developer stores both identifiers alongside each OTEL event, lists sessions using a Compliance Access Key with `read:compliance_user_data`, and matches on organization and user. For local sessions, which run on users' machines, the list and retrieve endpoints return the organization and the owner's `user.id` and email address.